**Where the tables in Settings went**

Denise writes the help-desk guides at an architecture practice. Her screenshots show tables in Claude Desktop's Settings for managing add-ons, and staff now report that they can't find those tables.

Claude Desktop v2.2553.0 (2026-09-17) updated Customize in third-party (3P) deployments to a full page. It replaced the old tables in Settings with redesigned lists for Skills, Plugins and Connectors, which gained search, an Add menu and a page per item. The same release moved Memory under Settings.

For staff on v2.2553.0 or later, Denise's guide should send people to the Customize page to search for a skill, plugin or connector, to add one from the Add menu, or to open an item's own page. Instructions about Memory should point to Settings.